**Our CLAUDE.md has turned into a dumping ground: release steps, frontend-only notes, everything. What should actually stay in there?**

Keep only the facts that Claude Code should hold in every session: build commands, conventions, project layout and "always do X" rules. CLAUDE.md is read at the start of each session, so it suits universal context. A multi-step procedure, or an entry that matters for just one part of the codebase, belongs in a skill or a path-scoped rule. In your case the release steps and the frontend-only notes are both candidates to move out. Large projects can break their instructions into topic-specific files, called rules, in `.claude/rules/`. Rules let you scope instructions to specific file types or subdirectories.